**Q: I've been scripting Claude Code's MCP setup for a while and always trusted the success message from `claude mcp add`. Has a success report always meant the change was verified?**

No. In versions before Claude Code v2.1.283, `claude mcp add`, `claude mcp add-json`, and `claude mcp remove` all reported success even when they couldn't confirm the change to `~/.claude.json`. From v2.1.283, when the file can't be read back after a change to a `user` or `local` scope server, the commands print `may not have been saved` or `may not have been removed` with the reason in parentheses. On an older version, a success line alone doesn't prove that the change landed, and `claude mcp get <name>` is the command that checks whether it's on disk.